**Q: My understanding is that uploading a new version of our org's Claude plugin normally makes it live for members, with no extra step. Have I got that right?**

That's right, with one exception. Create Plugin Version in the Claude platform's beta organization Plugins API adds a version to an organization-owned Plugin when you upload the new version's files, and that version becomes the one served to members.

```
POST /v1/organizations/plugins/{plugin_id}/versions
```

The exception is a Plugin whose served version has been pinned. Pinning happens when Update Plugin (`POST /v1/organizations/plugins/{plugin_id}`) is used to choose the served version. In that case the upload is stored, but members keep getting the pinned version.